**Why does the Claude Tag API return `compliance_configuration_restricted` when my POST only clears a setting? I'm not storing anything new.**

Under a restricted compliance configuration, such as zero data retention, the Claude Tag API (beta, Claude Enterprise organizations only) refuses all `POST` requests with this `403`. A request that merely clears a value is refused too.

The code has a second possible cause. If your organization uses a customer-managed encryption key, the API can refuse some requests with it, though that rule is narrower than the blanket refusal of every `POST`.

The next step is the same for both: ask your Anthropic account team which changes your organization can make.